`client.organization.users.remove(user_id)` removes an organization user in the Anthropic Python SDK. It sends DELETE /v1/organizations/users/{user_id} and returns a `UserRemoveResponse`. The `client.organization.users` resource has four methods, `retrieve`, `update`, `list` and `remove`, and it lists neither a `create` method nor a `delete` method. Here `client` is the SDK client.

```python
response = client.organization.users.remove(user_id)
```